The developer of a podcast show-notes tool keeps her Claude Managed Agents resources as files in a repository and has just run `ant apply`, the `ant` CLI command that manages those resources as code. Her next command needs the agent's ID and the environment's ID, and she only knows the file names that she chose herself.

Both IDs are in `claude-lock.json`. Inside it, every entry under `resources` is named after the file that it came from, and every entry carries an `id`. To find the agent defined in `./agents/summarizer.md`, she looks for the entry with that name and reads its `id`. She does the same for the environment's file. The two values then go into the `--agent` and `--environment-id` flags of `ant beta:sessions create`, which starts a session.